The plugin-dev frontmatter reference lists four best practices for `allowed-tools`, the YAML frontmatter field that restricts or specifies a Claude Code slash command's tools. Authors should be as restrictive as possible. Bash entries should carry command filters, for example `git:*` rather than `*`. The field should be specified only when it differs from the conversation's permissions, which the command otherwise inherits. Authors should also document why specific tools are needed.

```yaml
allowed-tools: Bash(git:*), Read
```